**Is the Tunnels API stable enough that I can assume it won't change on me?**

No, that assumption isn't safe. Anthropic's Tunnels API is in research preview, and it may change without a deprecation period. An integration built against it can therefore meet a change with no advance phase-out window. The preview status also comes with a requirement: requests must carry a specific beta header.

```
anthropic-beta: mcp-tunnels-2026-06-22
```

This applies to the certificate endpoints under `/v1/tunnels/{tunnel_id}/certificates` as well, whether the call creates, gets, lists or archives a certificate. The header name is `anthropic-beta` and the value is `mcp-tunnels-2026-06-22`.